**Getting server content into a Claude Code prompt without pasting it**

Text, JSON, structured data, or any other content type that an MCP server offers can reach Claude Code as an attachment with no manual copying. A prompt such as `Please review the API documentation at @docs:file://api/authentication` triggers the fetch by itself, unless it runs through `claude -p`, which keeps the reference as plain text. Besides this, servers that support the feature get list and read tools that Claude Code provides automatically. The feature is MCP resources, and the reference in the prompt is an @ mention.